A new hire inherits a chat app in which Claude lists a user's GitHub repositories. He searches the app's code for calls to GitHub's API, finds none, and wonders which piece is actually talking to GitHub.

The app uses Model Context Protocol (MCP), and that explains the missing calls. In an MCP setup for GitHub, the developer's server communicates in both directions with two parties: Claude and the GitHub MCP Server. The MCP Server contains tools like `get_repos()`, connects directly to GitHub's API, and handles all the GitHub-specific implementation details. The app's server therefore holds no GitHub logic of its own. To follow how repositories are fetched, the new hire should trace the path from his server to the MCP Server, and from its `get_repos()` tool to GitHub.